**Q: First time packaging an internal mod for Claude Code. What files and folders go in the directory we put on each machine?**

A mod is a plugin that runs code inside Claude Code, and you deliver it in a directory marketplace: a folder holding a manifest that lists plugins, plus the plugin itself. For a marketplace at `/opt/acme/claude-plugins/`, the manifest is `.claude-plugin/marketplace.json` at the root. The plugin goes in a subfolder such as `plugins/acme-guard/`, which contains `.claude-plugin/plugin.json`, `hooks/hooks.json` and `hooks/register.js`.

The manifest lists the plugin by its path relative to the marketplace directory:

```json
{
  "name": "acme-tools",
  "owner": { "name": "Acme" },
  "plugins": [
    { "name": "acme-guard", "source": "./plugins/acme-guard", "description": "Acme policy mod" }
  ]
}
```

The relative path is one of the conditions for the mod to count as your organization's.